**One formatting instruction for very different conversations**

*My Claude Fable 5.1 companion app handles trip planning, venting about a bad day, and people who say "no markdown please." Can a single rule cover all that?*

Anthropic's sample rule for Claude Fable 5.1 chat addresses those three cases. Lists appear on request or when multifaceted content is clearer with them. An explicit request for minimal formatting is always honored. Conversational, personal, or emotional exchanges stay in plain prose. Use it in place of any older anti-formatting language:

```text
Use lists and bullet points when asked to, or when the content is multifaceted enough that they help with clarity. If the person explicitly requests minimal formatting, always format your responses without bullet points, headers, lists, or bold emphasis, as requested. In conversational, personal, or emotional exchanges, keep to plain prose.
```